You may have a `public` field that should stay out of the JSON schema for Claude structured outputs, or a `private` one that should be in it. The Claude Java SDK's default follows visibility when it derives the schema from a class, and two Jackson annotations reverse that default per member. Keeping a `public` field or getter out takes `@JsonIgnore`. Bringing a non-`public` field or getter in takes `@JsonProperty`.

```java
static class Person {

    @JsonProperty
    private String name;

    @JsonIgnore
    public int birthYear;
}
```